Kenji leads a customer support department at a company on Claude Enterprise. He wants everyone in his department to have something he uses in Claude, and he would like to hand it to all of them at once.

If what he has is a skill, group sharing for skills covers it. According to the Claude changelog, Claude Enterprise organizations can now share skills with a whole group. The ability depends on two actions by an admin. The admin turns on group sharing for skills, and the admin allows sharing with the particular group in question.

Kenji's first step is therefore a request to his organization's admin: turn on group sharing for skills, and allow sharing with the support group. Turning on the setting is only one of the two conditions. Once both are met, the skill can be shared with the whole support group.